**Adding up span durations gives me too much time**

*Pretty new to tracing, so bear with me. I sum the tool call time and the model request time inside a turn, and I expected them to happen one after another. We use the Claude Managed Agents beta with async tools enabled. Is summing wrong?*

It can overcount. In a session with async tools, the OpenTelemetry span of a call that the API runs can overlap model requests, so the same stretch of time can belong to both. Write your analysis so that it allows a call span and a model request to be in progress together.

That call span is a child of the turn span in which the call runs. Scripts, and calls that have no event, have no span to add.